# Upgrade note: moving Claude Code from 1.0.44 to 1.0.62

Someone who upgraded Claude Code from version 1.0.44 (July 7, 2025) to 1.0.62 (July 28, 2025) met changed habits as well as new features.

## Habits that changed

Prompt input undo moved to Ctrl+_ in 1.0.45 (July 10, 2025). This kept existing Ctrl+U behavior intact and lined up with the undo shortcut in zsh.

Custom slash commands stored in subdirectories changed names in the same release, because namespacing was restored:

```
.claude/commands/frontend/component.md  ->  /frontend:component
```

The old form, `/component`, was no longer that command's name.

The auto-compact warning came later than before, since 1.0.51 (July 11, 2025) lifted its threshold from 60% to 80%.

## Additions for command authors

Slash command frontmatter accepted `argument-hint` from 1.0.54 (July 19, 2025). Specifying a model in a slash command became possible in 1.0.57 (July 23, 2025).

## Additions for hook authors

Hooks are commands triggered by events in Claude Code, and three new events fell inside this range. PreCompact came with 1.0.48 (July 10, 2025). UserPromptSubmit came with 1.0.54, which also added the current working directory to hook inputs. SessionStart, for initializing a new session, came with 1.0.62.

## Additions for Windows users

Version 1.0.51 introduced native Windows support, with Git for Windows as a requirement. Mode switching there used alt + m as of 1.0.54. Version 1.0.56 (July 23, 2025) enabled shift+tab for the same purpose, provided that the Node.js version supported terminal VT mode.